One Admin API request at a warehouse-robotics support desk tries to attach a bucket in two fields at once, `safeguards_storage` and `transcripts_storage`, for Enterprise Frontier Safeguards (beta) customer-owned storage. It returns a 400 error refusing the bucket in `transcripts_storage`. A failed check changes nothing, so `safeguards_storage` wasn't attached either, and the team would like to make progress on that half.

Whichever error refused the bucket, the same attach request can be sent without `transcripts_storage`. If Anthropic accepts it, only `safeguards_storage` is attached.

Acceptance isn't guaranteed. If the shorter request returns `transcripts_storage_required`, leaving the field out won't work, and two routes remain: use a bucket that can receive Transcripts and Safety Cases, or contact your Anthropic account team.